**Case study: a script-writing task meets a strict command filter**

A team offered Claude's bash tool (`bash_20250124`) and placed this Python check in front of every command:

```python
import shlex

ALLOWED_COMMANDS = {"ls", "cat", "echo", "pwd", "grep", "find", "wc", "head", "tail"}
SHELL_OPERATORS = {"&&", "||", "|", ";", "&", ">", "<", ">>"}


def validate_command(command):
    try:
        tokens = shlex.split(command)
    except ValueError:
        return False, "Could not parse command"

    if not tokens:
        return False, "Empty command"

    executable = tokens[0]
    if executable not in ALLOWED_COMMANDS:
        return False, f"Command '{executable}' is not in the allowlist"

    for token in tokens[1:]:
        if token in SHELL_OPERATORS or token.startswith(("$", "`")):
            return False, f"Shell operator '{token}' is not allowed"

    return True, None
```

They then walked through a multistep job of the kind a current model such as `claude-opus-5-6` can chain across tool calls: install the requests library, write a script that fetches a joke from an API, and run it. The job takes three calls, and without a filter the last one finds the file from the second because the session keeps its state.

| Call | Outcome under the check |
| --- | --- |
| `pip install requests` | Refused, since `pip` is outside the allowlist |
| `cat > fetch_joke.py << 'EOF'` heredoc | Refused, since `>` stands as its own token |
| `python fetch_joke.py` | Refused, since `python` is outside the allowlist |

The filter blocked all three legitimate calls, and it likewise blocks spaced `&&` chaining and pipes. Yet `cat data.txt|grep x` gets through, because the tokenizer leaves `data.txt|grep` as one token. The check is therefore no enforcement boundary. The team had to choose which commands and operators their application permits, and they ran the session in a container, since isolation in a container or virtual machine is the real control.